**Where does the caching flag go? My Claude API message is just a string.**

A plain string has nowhere to put it. The shorthand message form gives you no place for the `cache_control` field, which is what marks a cache breakpoint for prompt caching:

```json
{"role": "user", "content": "Hi there!"}
```

Switch to the longhand form with an explicit text block, and set `cache_control` to `{"type": "ephemeral"}` on that block:

```json
{
  "role": "user",
  "content": [
    {
      "type": "text",
      "text": "Hi there!",
      "cache_control": {"type": "ephemeral"}
    }
  ]
}
```

This example shows only the shape. "Hi there!" is far too short to be cached, because there is a minimum length that depends on the model: 4,096 tokens for Claude Haiku 4.5.